# Decision guide: who inspects the JavaScript in Code Mode?

With Claude Code's experimental Code Mode on, Claude writes JavaScript that makes tool calls, and the `REPL` tool runs it. There are three ways to have that code inspected before it starts.

**Rely on the auto mode classifier** when review of the code as written is enough. The classifier looks at each piece of code before it runs, not at each tool call, and it can't see values that are computed at run time, such as a path pulled from search output. Keep rules or hooks for calls that you must control. Some calls can still prompt, such as those in code you approved yourself after repeated classifier blocks.

**Write a `PreToolUse` hook** when you want your own automated check. Match `REPL` and read the JavaScript from `tool_input.code`.

**Add an `ask` rule for `REPL`** when you want to read and approve each piece yourself. Save this in `~/.claude/settings.json`:

```json
{
  "permissions": {
    "ask": ["REPL"]
  }
}
```

This option has trade-offs:

- The prompt doesn't show the code. Press `Ctrl+O`, expand the **Code** row, and press `Ctrl+O` again to get back to the prompt.
- A subagent's code isn't shown in that view from the main conversation.
- In auto mode, your approval starts the code even when the classifier would have blocked it, and the code's project edits and read-only commands then run unprompted.
- If Claude reports that the code can't start a subagent, remove the rule.